Owen's deployment routine for AI agents depends on git, docker, jq and an internet connection. He has been warning people about this in chat, one by one, and wants the requirements to travel with the routine itself.

His routine is a skill in the Agent Skills format, so he can use the optional `compatibility` field in `SKILL.md`. It indicates environment requirements such as intended product, required system packages or network access, and must be 1-500 characters if provided:

```yaml
compatibility: Requires git, docker, jq, and access to the internet
```

Other valid uses include `compatibility: Designed for Claude Code (or similar products)` and `compatibility: Requires Python 3.14+ and uv`.

Most skills do not need this field. It should appear only when a skill has specific environment requirements, so Owen omits it from his commit-message skill, which is pure text.